Resort staff who install a ski-area snow-report bot type their own label for the remote lift-status service. One of them entered `summit:lifts`, and every request from that resort to Claude Opus 5.6 now fails with HTTP 400.

The label is being passed as the server `name` in the MCP connector, the beta Messages API feature that links Claude to remote Model Context Protocol (MCP) servers. On Claude Opus 5.6 and Claude Sonnet 5.6 the API inspects that name. It returns error code `mcp_server_name_invalid` when the name is empty, too long, or includes an unsupported character. A colon is one such character, which also rules out `localhost:8080`.

The bot should keep the staff label for display and send a short identifier built from ASCII letters, digits, hyphens and underscores, in the style of `example-mcp`. Here `summit-lifts` fits, used both as `name` and as the toolset's `mcp_server_name`.